**Q: Claude Code sessions in our self-hosted environment call our internal services. I assumed those services can't tell which session is calling and simply have to trust anything inside the network. True?**

No. Your own services can verify a session's identity by validating its session token before they grant access.

In a self-hosted environment, Claude Code cloud sessions execute on hosts your organization operates and reach internal services from inside your network. A session is one Claude Code task that a developer started, and token validation lets a service confirm the session's identity instead of relying on network location alone. The self-hosted environments feature is in public beta on Team and Enterprise plans and is off by default.